An appointment-scheduling assistant serves hair salons, auto shops, and some clients whose requests include protected health information (PHI). Its architect sketches a split into two workspaces inside the one existing organization, intending to add the new protections only to the salon-and-shop side.

To keep PHI out of Enterprise Frontier Safeguards (EFS) on Claude Platform, the split happens at the organization level, with two organizations for customers' traffic:

- The current organization goes on carrying the traffic that includes PHI, and it doesn't get EFS.
- A second organization carries the traffic without PHI. It is set to **Customer use** and is separate from the company's internal organization.

The salon and auto-shop requests therefore move to the second organization, where the company sets up EFS and onboards those customers after accepting the terms. The requests with PHI stay where they are today.